**Reviewing a teammate's new subagent tool description for Claude Fable 5.2. What should I check that it covers?**

Look for three things: what a subagent adds to the cost of a session, when delegation is worth it and when it isn't, and how the model should brief a subagent that it starts. The text should be adapted to your own requirements, including when it tells the model to delegate.

If Claude Fable 5.2 still delegates too much, have your teammate say more about what a subagent costs in your harness, then test the change. In Anthropic's testing at `high` effort, a longer description focused on cost roughly halved the number of subagents compared to a shorter version. Roll out the edited description in new conversations only.